The user profile ID on a Linked billing (beta) request decides which customer is charged when the request bills the customer. If it names the profile of a different linked customer, Anthropic bills that customer's organization and returns no error. Check the ID on each Claude API request for that reason. Testing costs money too: a test customer, meaning a second Claude organization of your own used to try the flow, pays real money for billed requests, as any customer would.